**Q: Scripting EFS onboarding. Is it always two API calls, create and then mark, or can I cut it down?**

You can cut it to one. When you onboard a customer to Enterprise Frontier Safeguards (EFS) through the API, a single request can both create the user profile and mark it as eligible.

The two-call version also works: create a user profile, then mark it as eligible. Creation is needed only when the customer has no user profile yet, so for a customer who already has one, go straight to marking. The request that marks a profile as EFS eligible is the same one used for zero data retention (ZDR). Whichever route you script, store the user profile ID with your customer record.